**Can a token saving seen elsewhere be copied into a projection?**

Not as a number. A developer may have seen a more capable Claude tier finish tasks with fewer tokens than a smaller one, and that tendency is a fair expectation. How large the gap is varies with the regime of the workload and with the two models involved. The existing measurements also come from single draws. In a Claude cost search these observations are called token-economy evidence, and they indicate which way token use moves without fixing by how much.